**Reaching private servers without inbound firewall rules**

One outbound connection is enough for Claude Managed Agents to reach Model Context Protocol (MCP) servers in a private network. A lightweight gateway, deployed by the customer, opens that connection, so the setup involves neither public endpoints nor inbound firewall rules. End-to-end encryption covers the traffic. This mechanism is what Anthropic calls MCP tunnels, announced as a research preview on May 19, 2026.